**Q: Can one API listing give me every plugin ID I might put on a Claude Tag Bundle?**

No, because the lookup depends on who published the plugin. For plugins from your own organization, list plugins with the Plugins API, filter by `owner_type=organization`, and take the `id` of each result. Plugin IDs start with `plugin_`, and the key needs the `read:plugins` scope.

Plugins published by Anthropic aren't listed by the Plugins API. For those, read the plugins of a Bundle that should run the plugin, add it to that Bundle in claude.ai, and read the list again to see the new ID. Bundles load plugins into Claude's sessions in Slack, and the Claude Tag API that manages them is in beta for Claude Enterprise organizations only.